**Adverse event subsections in `04-protocol-operations.md`**

`04-protocol-operations.md` is the Step 4 reference file of the clinical trial protocol skill in Anthropic's `anthropics/life-sciences` GitHub repository. Among the adverse event subsections it tells Claude to generate are six with these target lengths:

- 8.3.4 Time Period and Frequency for Event Assessment and Follow-Up (50 lines)
- 8.3.5 Adverse Event Reporting (50 lines)
- 8.3.6 Serious Adverse Event Reporting (80 lines)
- 8.3.7 Reporting Events to Participants (30 lines)
- 8.3.8 Events of Special Interest (30 lines)
- 8.3.9 Reporting of Pregnancy (40 lines)